**`browser_toolset_20260801` in the Claude Messages API**

`browser_toolset_20260801` is the `type` of the browser toolset, a single `tools[]` entry in the Claude Messages API that declares the browser tool family. The entry carries no `name` field. The model is served the family's tool, and any members that were disabled through the entry's optional `configs` overrides are removed from that tool's schema.

```json
{
  "type": "browser_toolset_20260801"
}
```